**Where an Admin API key is refused: Claude API service accounts**

An Admin API key is not a valid credential for managing service accounts in the Claude API. What these calls need instead is an OAuth access token that carries the `org:admin` scope, which `ant auth login --scope org:admin` provides and which can also come from a workload identity federation rule. This holds for every endpoint whose path begins with `/v1/organizations/service_accounts`, from Create Service Account to Remove Workspace From Service Account, in the beta reference.